A real-estate listing writer has one function that records a brokerage as approved for no data retention, and the team is estimating a second integration to undo it. No second integration is needed.

On the Claude API, setting and removing a zero data retention (ZDR) eligibility mark go through the same user profile update, `POST /v1/user_profiles/{id}`, with the same `platform-efs-attestation-2026-11-05` beta in the `anthropic-beta` header. Only the value of `efs_edc_20261119` in `policy_attestations` differs. Setting against a list version sends `{"type": "list", "eligibility_list_id": "elst_..."}`, and removing sends `null`:

```json
{"policy_attestations": {"efs_edc_20261119": null}}
```

Order matters: the team first stops sending the brokerage's requests with ZDR, because removal doesn't do that. The mark should also remain if the brokerage has Enterprise Frontier Safeguards through the platform.